**Q: I ran `ant auth login` successfully, but my Claude SDK script doesn't seem to be using that sign-in. What could be overriding it?**

Check whether `ANTHROPIC_API_KEY` is set in your environment. After you sign in with Anthropic's `ant` CLI, both the SDK and the CLI pick up those credentials on their own, with one exception: this automatic use applies only when `ANTHROPIC_API_KEY` is not set. A key you exported earlier with `export ANTHROPIC_API_KEY="sk-ant-..."` may still be present in that shell, and the SDK and CLI read that variable automatically. To rely on the CLI sign-in for Claude API calls, run your script in an environment where the variable isn't set.